**From [640, 360] to (1280, 720) and back**

With 1280x720 screenshots of a 2560x1440 display, a point of `[640, 360]` from Claude's computer use tool lands on display pixel `(1280, 720)`. The x result is `x * display_width // screenshot_width`, and y follows with heights. To report a display position in screenshot pixels, swap the two sizes. A driver for the beta computer toolset holds this logic; in the TypeScript SDK the reverse direction is a `toScreenshot` helper you write with `Math.floor`:

```typescript
const SCREENSHOT_SIZE = { width: 1280, height: 720 };
const DISPLAY_SIZE = { width: 2560, height: 1440 };

function toScreenshot(x: number, y: number): [number, number] {
  return [
    Math.floor((x * SCREENSHOT_SIZE.width) / DISPLAY_SIZE.width),
    Math.floor((y * SCREENSHOT_SIZE.height) / DISPLAY_SIZE.height)
  ];
}
```